**`ToolSearch` calls in Claude Agent SDK output**

`ToolSearch` is the call Claude makes to load a deferred tool schema. It belongs to tool search, the Agent SDK feature that loads tools on demand, and tool search is on by default. An application in Python or TypeScript that prints Claude's tool calls may therefore see a `ToolSearch` entry in addition to calls to its own custom tool, such as a `convert_units` unit converter.